A logistics company's IT lead, Marek, keeps a spreadsheet in which dispatchers are supposed to note each task they hand to Claude. Some start tasks in Claude, some in the desktop app, and some from a phone in the yard. The sheet is always incomplete, and he wonders whether any record exists that doesn't depend on people remembering.

The Compliance API is the record he is looking for. It is the API through which an organization can retrieve Cowork sessions, and Claude Cowork sessions run via Claude, Claude Desktop, and Claude Mobile are all captured in it. All three of his dispatchers' entry points are therefore included. For local sessions, which run on a user's own computer, it is Claude Enterprise admins who can retrieve the content through the Compliance API.